To get from an empty page to a usable media stream with the Zoom Video SDK for web, an app follows a fixed sequence, whatever its framework. The Zoom plugin's framework-integrations guide says the order should always be `const client = ZoomVideo.createClient();` first, `await client.init(...)` second, and `await client.join(...)` third. Only once the join has happened does the app run `const stream = client.getMediaStream();`. The guide marks this last call with the warning "ONLY after join()".